A print shop's agent operates old layout software by looking at the screen, clicking and typing. It ran on Claude Opus 5 through the Claude API. Pointed at Claude Fable 5.2, it gets a 400 error before the first click, although the beta header is still in place.

The agent declares the earlier computer use tool, `computer_20251124`. Claude Opus 5 accepts that tool with its beta header. Claude Fable 5.2 and Claude Mythos 5.2 return a 400 error for it on every platform except Amazon Bedrock.

The replacement is the computer use toolset, declared as `computer_toolset_20260801`. Swapping the name is half of the work: the agent loop, meaning the code that carries out the model's actions and reports the results, also has to be updated for the toolset. The same two steps apply to an agent that moves to `claude-mythos-5-2`.